To see how training went for an scVI model used in single-cell integration, the bio-research plugin's `scrna_integration.md` reference (scvi-tools skill) plots the history with `model.history["elbo_train"].plot()`. The run behind that plot uses a batch size of 128 and a ceiling of 200 epochs, and it has early stopping enabled with patience set to 10. All four settings are arguments to the model's `train` method:

```python
model.train(max_epochs=200, early_stopping=True, early_stopping_patience=10, batch_size=128)
```